An engineering firm hosts its own copy of the Python packages its teams use. Henrik, a platform engineer, added that server to the permitted hosts, yet installs from a chat still fail with `Tunnel connection failed: 403 Forbidden`.

Installing from a private mirror takes two things in the advanced file analysis sandbox, the isolated local VM where Claude runs code for Chat in Claude Desktop on third-party (3P). The mirror's host must be in `allowedEgressHosts`, and the command itself must name the mirror, because package managers otherwise contact their default index. With pip, `--index-url` does this (the address below is a placeholder):

```
pip install --index-url https://mirror.example.com/ openpyxl
```

Henrik tells users to give Claude the mirror's address. This requires Claude Desktop 2.42304.0 or later. By default the command runs without an approval prompt and can run what it downloads from the mirror.